A general counsel is reviewing two sets of edits to the same services contract. One strikes a few words; the other swaps out entire paragraphs. She has to decide which style her team should use when the choice isn't obvious.

Anthropic's claude-for-legal repository takes a position on this in its vendor-agreement-review skill, which guides Claude's review of inbound vendor contracts. The rule is "When in doubt, smaller."

The skill calls small edits surgical redlines: striking a word, inserting a phrase, or restructuring a subclause. According to the skill, these signal "we have specific asks," and they are faster to read, understand and accept. It also cites how clients react. A client who receives a surgical redline trusts that the reviewer read carefully, while a client who receives a wholesale replacement wonders whether the reviewer read at all.